**Capturing what tools returned in Agent SDK traces**

File contents, Bash output, and results from MCP tools, WebFetch, and WebSearch can be recorded in a Claude Agent SDK OpenTelemetry trace. They arrive as a `tool.output` span event on `claude_code.tool`, cut off at 60 KB per attribute unless `CLAUDE_CODE_OTEL_CONTENT_MAX_LENGTH` sets another length. This works only with beta tracing on, meaning `OTEL_TRACES_EXPORTER` plus `CLAUDE_CODE_ENHANCED_TELEMETRY_BETA=1`. Different gates decide whether span attributes hold tool content. The pipeline needs approval to store this material before anyone enables the variable responsible, `OTEL_LOG_TOOL_CONTENT=1`.